Two differently written stop requests have the same effect on open workflow runs in Claude Managed Agents (beta). A developer whose agent has dynamic workflows enabled might expect that targeting just the main thread treats the runs differently from an untargeted stop. For open runs and their threads, there is no such difference. Whether the `user.interrupt` leaves out `session_thread_id` or sets it to the primary thread's ID, the runs receive identical treatment.